`order` is a query parameter on the Claude API list endpoints that support sorting. It sets the sort direction of the results and takes one of two values, `asc` or `desc`. It also constrains pagination: the opaque cursor passed in the `page` query parameter is valid only with the `order` under which that cursor was created.